Breaking the social engineering attack chain before phishing turns into a breach is an outcome that Doppel claims in its Claude Marketplace listing. The mechanism given is sharing: when a threat is seen in any one place, defenses get stronger everywhere, because Digital Risk Protection, Email Security, and Human Risk Management all draw on a single common layer. Doppel, a Claude-powered social engineering defense platform, names it the Superintelligence Layer.